One agent deployed to Microsoft Foundry (hosted on Azure), Microsoft Foundry (hosted on Anthropic) and Claude Models on Google Cloud (Google managed) needs a model that thinks after tool results on all three. Without using a beta, the Messages API candidates number seven: Claude Haiku 5.5, the Sonnet versions Claude Sonnet 5, 5.5 and 5.6, and the Opus versions Claude Opus 4.8, 5 and 5.5. Each has interleaved thinking marked Available on all three platforms.